**New to Zoom Apps here. I figured that once I list a capability in `config()`, it's mine to use, whichever version of Zoom the person happens to be running. Is that how it works?**

It isn't. Requesting a capability does not guarantee that the current Zoom client version provides it. In the Zoom Apps SDK, the response from `zoomSdk.config()` has an `unsupportedApis` property, which names the capabilities the app asked for that the current client version lacks:

```javascript
const configResponse = await zoomSdk.config({
  capabilities: ['getMeetingContext', 'getUserContext'],
  version: '0.16'
});

console.log(configResponse.unsupportedApis);
```

The zoom-apps-sdk skill in the partner-built Zoom plugin for Claude (anthropics/knowledge-work-plugins) advises inspecting `configResponse.unsupportedApis` after `config()`. It recommends this in addition to calling `zoomSdk.getSupportedJsApis()`, which returns the list of APIs that are available.